**Q: I figured AdWhispr Ads has one generic launch tool that Claude calls for every ad platform. Is that how it's built?**

Not quite. The AdWhispr Ads plugin for Claude does list `launch_campaign`, but it also lists more specifically named launch tools: `launch_search_campaign`, `launch_pmax_campaign`, `launch_meta_ad`, `launch_tiktok_campaign`, and `launch_cloned_ad`. A related tool is `clone_tiktok_ad`. For ad accounts, the plugin has `connect_ad_account`, `list_ad_accounts`, and `get_account_performance`. Two further campaign tools, `list_campaigns` and `pause_campaign`, complete the account and campaign set, which comes to twelve tools.